"For informational purposes only. Not investment advice." is the disclaimer at the foot of tear sheets from the S&P Global plugin. Above it sits an attribution line, "Data: S&P Capital IQ via Kensho | Analysis: AI-generated | [date]". Both lines are centered and italic, set at 7pt (docx size 14) in the color 666666. They are returned together as a docx `Footer` by the tear-sheet skill's `createFooter` function, which takes the date as a string:

```javascript
createFooter("February 23, 2026")
```